Cash-flow-snapshot, a skill in Anthropic's small-business plugin, ends each run with one line on what happened and then follow-up offers. Claude proposes the single most relevant next step plus at most two others, and never repeats an offer the owner declined in that session. The listed options are `/plan-payroll`, offered if a payroll crunch was flagged; `invoice-chase`, which pulls collections forward; and `/close-month`, so that the next forecast runs on clean books.